**Q: My Claude Managed Agents session stopped with `budget_reached`. I believe I can get it going again, but that removing the budget can't be undone. Is that correct?**

Correct on both counts. When a session reaches its budget, the hard spending cap set at creation, it idles with `stop_reason: budget_reached`. According to the CMA API reference in Anthropic's launch-your-agent skill, there are two ways to resume, both through `POST /v1/sessions/$SESSION_ID`.

The first is to raise the cap by sending a higher `max_list_cost`, whose `amount` is whole US cents as a string. The second is to remove the budget with this body:

```json
{"budget": null}
```

Removal is a one-way change, so raise the cap if you want the session to keep a limit.